Marking the system prompt specifically for Claude API prompt caching calls for a block to attach the marker to. In TypeScript, the prompt is therefore wrapped in a `type: "text"` object, given a `cache_control` field, and placed in an array that becomes the `system` argument of `client.messages.create`. This is manual cache control applied to the system prompt.

```typescript
system: [
  {
    type: "text",
    text: "You are an expert on this large document...",
    cache_control: { type: "ephemeral" },
  },
],
```